**Q: How many papers should I end up tracking in the scientific-problem-selection meta-framework?**

About 30-50 in total. Skill 9, the meta-framework in the bio-research plugin of Anthropic's knowledge-work-plugins repository, calls this set the project's foundation and suggests a rough count per stage:

- ~10-15 key papers from Skill 1 (Ideation)
- ~5-10 technical papers from Skill 2 (Risk)
- ~5-10 impact exemplars from Skill 3 (Impact)
- ~5 parameter lessons from Skill 4 (Parameters)
- ~3-5 pivot examples from Skill 6 (Adversity)

Ideation supplies the largest share, and the pivot examples from adversity planning make up the smallest. All of the counts are approximate.